Code written against an earlier API or a preview shape has a way forward, since migration paths to the GA version of Claude Managed Agents exist. Two features of the product are also worth telling apart. Packaging and loading are the concerns of skills, while resource shape, scoping and lifecycle are the concerns of memory. `ant apply` in the `ant` CLI can keep skills and memory stores as version-controlled files.